**Archive** comes with no grace period when applied to an MCP tunnel in the Claude Console. From the moment the action is selected, the tunnel stops accepting connections, and the change is permanent. An MCP tunnel is a research preview feature of Claude Platform that routes traffic to MCP servers running in your private network. If a Claude Managed Agents session still depends on the tunnel to reach one of those servers, move it off the tunnel before archiving.